**We run self-hosted Claude Managed Agents with Docker Compose, and our MCP server uses a cert from an in-house authority. How do I get the container to trust it?**

Start with `.env`. If it already sets `SSL_CERT_FILE`, add the authority's certificate to the file that it names. Otherwise, mount the certificate:

1. Save it as `ca.pem` beside `docker-compose.yml` and run `chmod go+r ca.pem`.
2. In `docker-compose.yml`, uncomment the mount to `/etc/cma-server/ca.pem`. When the `cma-server` service has its own `volumes:` list, add the mount there as well.
3. Set `SSL_CERT_FILE=/etc/cma-server/ca.pem` in `.env`.
4. Run `docker compose up -d --force-recreate cma-server` in a terminal with no `ANTHROPIC_`, `CMA_`, `SSL_CERT_`, or proxy variables set, using the `COMPOSE_FILE` value or `-f` options that started the stack.

Then allow the Model Context Protocol (MCP) host and apply that change.